Zapier for Home Services is a plugin listed in the Claude marketplace on claude.com. Its listing describes it as a way to run the office side of a home service business that uses Jobber, Housecall Pro or ServiceTitan. Four kinds of office work are named at the top of the description: answering new leads, chasing estimates that are still open, texting appointment reminders to customers, and getting more Google reviews.